Owner and Primary owner are the claude.ai roles to use on a Team or Enterprise plan when you request review of sign-up from your connector, part of the Signing in with Claude beta. The role must be in the claude.ai organization that owns the listing. The claude.ai Admin role can't manage listings, and a custom role might not work. One more role is needed on that same Claude account: Admin in the Claude Console organization. Together, the two roles let you find the connector in the Console and request its review.